**Why Connect asks about the GitHub CLI sign-in**

A person who presses **Connect** on the GitHub connector in Claude Desktop on 3P (third-party) may be asked to let Claude use their existing `gh` sign-in. Agreeing gives Claude everything that the GitHub CLI sign-in can reach, narrowed only by `toolsets`, `readOnly` and `toolPolicy`. This prompt appears because the administrator's `managedMcpServers` entry for GitHub was written without a `clientId`.